The `catalyst-calendar` skill in Anthropic's anthropics/financial-services repository ends its weekly preview with a part titled "Position Implications". It covers three things: events that could move specific positions, any pre-positioning recommended, and risk management ahead of binary events. The repository's README states that nothing in it is investment advice and that outputs are analyst work product drafted for review by a qualified professional.